A procurement officer at a university library, Tomasz, needs a dataset subscription and some supporting software. He wants to see several candidates side by side, and he hopes to ask the seller of his preferred option for a deal made specifically for his institution.

According to its listing in the Claude marketplace, the AWS Marketplace plugin supports each of these steps. The listing calls it the AWS Marketplace MCP and says it helps users find a technology solution among over 30K software, data and services offerings on AWS Marketplace. The same listing says it helps compare alternatives and request private offers from sellers. For Tomasz, the order follows naturally: find candidates in the catalog, compare them, then request a private offer from the seller he chooses. Because the catalog includes data as well as software, both of his needs fall within it.